**Q: If `ncr-writeup` in the claude-for-manufacturing plugin runs twice on the same NCR, I'd expect one register row rather than a duplicate. Is that how it's keyed?**

Yes. The quality register record has a required `record_key` field, a string written by `ncr-writeup` in the form `<site>_<ncr_ref>`, which joins the site to the nonconformance report (NCR) reference:

```yaml
record_key: Fairview_NCR-2026-0141
ncr_ref: NCR-2026-0141
site: Fairview
```

This value is the `ArtifactData` document key in `ncrs`, so a second run on the same NCR overwrites the existing document. Because `ArtifactData` `set` replaces the whole document, a skill reads the existing row first and carries forward every field it does not own.